**`revoked.txt` and `policy.yaml` in openshell-policy**

`revoked.txt` is a file that sits beside a profile's `policy.yaml` in the openshell-policy reference of the anthropics/claude-quickstarts repository (`managed-agents/self-hosted-sandboxes/openshell-policy`). A profile is one kind of agent, and its `policy.yaml` holds the starting network grants. To withdraw access, an operator removes the rule from `policy.yaml` and lists the rule's destination in `revoked.txt`, written as one `host:port` per line. Git tracks both files, so the change is a normal commit. Existing NVIDIA OpenShell sandboxes that already have the rule retain it until they are replaced, so the operator should also stop those sessions.